**Effort as an accuracy setting (Claude Managed Agents, beta)**

`effort` is a field on a Claude Managed Agents agent's `model` object:

```
model: {"id": ..., "effort": ...}
```

Raising it above the model's default is one of three ways to improve accuracy for an agent that answers one question at a time. The other two are giving the agent the documents and tools it needs and telling it in its `system` prompt to check its own work before replying. On Claude Fable 5.2 and Claude Mythos 5.2, go above `high` only where a gain is measured.